**Q: I'm new to our Claude Enterprise analytics and assumed the token usage report gives one "total tokens" number per day. What does a row really contain?**

A row splits usage into several metrics. Every result row from `GET /v1/organizations/analytics/usage_report` reports:

- `uncached_input_tokens`: uncached input tokens processed
- `cache_creation`: input tokens for cache creation
- `cache_read_input_tokens`: input tokens read from the cache
- `output_tokens`: output tokens generated
- `requests`: the number of API requests in the row's scope (execution spans for sandbox / code-execution events), as a number or null
- `server_tool_use.web_search_requests`: the number of web search requests made

The endpoint is open to organizations on a Claude Enterprise plan with an API key that has the `read:analytics` scope. It is a legacy report; for a new integration, use `GET /v1/organizations/analytics/usage`.